**Q: The setup screens only suggested a handful of apps. We keep a lot of knowledge in other tools, one of them built in-house. Am I stuck with the suggested ones?**

You aren't limited to them. The guided onboarding for Claude's enterprise search project ("Ask Your Org," on Team and Enterprise plans) recommends a few connectors, which are the integrations that let Claude search your work apps, but you can add more. Connectors available through Settings > Connectors can be added to the project.

For a tool like your in-house one, custom connectors are also supported, with one condition: your organization has to permit them. Without that permission, your options are the connectors available through Settings > Connectors.